Tools on `always_allow` are the only ones that fit a Claude Managed Agents (beta) async tools client that never checks a call's permission outcome. Such a client runs the tool as soon as the `agent.custom_tool_use` event arrives, as in this Python branch of its stream loop, where `deploy` is the client's tool function:

```python
case "agent.custom_tool_use" if event.name == "deploy":
    threading.Thread(target=deploy, args=(event.id, event.input)).start()
```

A custom tool created through the API is on `always_allow` by default.